Because callbacks can land on any of several servers, the team behind a car-sharing app keeps unfinished Claude logins in a shared cache. When a callback arrives, they use the random value in its URL as the cache key and treat a hit as proof that the request is genuine.

That lookup is unsafe in Sign in with Claude, which is a Beta Service. The random value is `state`, created by the back end when it redirects the user to Claude. The callback's `state` must match the stored one, and the stored one has to be read from the session of the browser that delivered the callback. If the back end finds it through the callback's own `state`, a forwarded link can sign the user in as someone else.

A cookie ties the stored value to the browser. It needs `SameSite=Lax` so that it arrives on the redirect from `auth.claude.com`.